Darnell looks after Claude Code on laptops and build machines, all behind a gateway, and wants commands to keep getting their automatic review. That review is auto mode, where a classifier checks actions before they run. He should finish three steps before February 16, 2027:

1. Update every Claude Code install to v2.1.345 or later. From that date, an earlier version can show a permission prompt, a denial, or a request error.
2. Stop the gateway prompts and denials. Have the gateway forward the `anthropic-beta` header (on Amazon Bedrock InvokeModel, the `anthropic_beta` body field) and the `safeguards` body field unchanged, and keep `safeguard_results` in responses. Remove `CLAUDE_CODE_AUTO_MODE_SERVER=0`, and `CLAUDE_CODE_DISABLE_EXPERIMENTAL_BETAS=1` if the gateway doesn't need it. Restart Claude Code.
3. Test each setup on v2.1.345 or later to see whether the server checks it.